The Focus callout in the teacher guide of the `k12-check-for-understanding` skill (Anthropic's `anthropics/k12-teacher-skills` repository) is three or four short sentences, one thought each, with students as the subject. It covers what students do, in a teacher's words; the constraints the confirmed focus carries, namely number range, denominator set, operation and representational form, in a sentence of their own; and why this focus now. It is stated as a fact about the mathematics, not as an account of how the focus was settled. In the HTML it is the `<div class="lc-focus">` block.